A lawyer who finishes reading a vendor AI review chooses the next move from a decision tree. The defaults number five (draft the X, escalate, get more facts, watch and wait, something else), and they are meant to be adapted to the particular review instead of repeated unchanged. Closing with this tailored tree, and leaving the choice to the lawyer, is an instruction to Claude in the `vendor-ai-review` skill of Anthropic's claude-for-legal repository.